The `cloud` and `self_hosted` environment types in Claude Managed Agents determine where the file and bash tools of the prebuilt toolset `agent_toolset_20260401` execute. With `cloud`, Anthropic runs those prebuilt tools on the session's container. With `self_hosted`, the developer's own worker both supplies and runs the file and bash tools. The two web tools, `web_search` and `web_fetch`, are an exception and stay on Anthropic's servers in either type.